**Q: Could someone walk me through what goes on after I add web fetch to a Claude API request? I can't tell who decides what.**

With a supported model such as `claude-opus-5-6`, the work is split between Claude and the API in four steps:

1. Claude decides when to fetch, based on the prompt and the URLs available.
2. The API retrieves the full text content from the specified URL.
3. If the target is a PDF, the API returns it as base64-encoded data and processes it like a PDF document you had attached directly.
4. Claude analyzes the fetched content and responds, with optional citations.

Adding the web fetch tool makes fetching possible, while the decision to fetch stays with Claude. Your part is to include the tool in `tools` and supply the prompt.